**Zoom General App: where do webhook settings live?**

They are in the Access tab. The App Types reference in the partner-built Zoom plugin for Claude lists three items that a developer configures there for a General App, the modular Zoom Marketplace app type. The Secret Token is used to verify webhook notifications. Event Subscription is the setting for the webhooks themselves. WebSockets provides real-time event connections. For webhooks, the two items that concern you are Event Subscription and the Secret Token; for a real-time event connection, the WebSockets item sits in the same tab.